The Zoom plugin's guide "Meeting Details with Event Subscription" (partner-built, in anthropics/knowledge-work-plugins) gives two best practices for a webhook receiver. "Return 200 for webhooks" means answering with HTTP 200 even on processing errors, in order to prevent retries. "Store events for audit" means logging all events for debugging and compliance. The guide's complete example appends each event to a list and ends the handler with a 200:

```javascript
meeting.events.push({
  type: event,
  timestamp: new Date().toISOString(),
  data: payload
});
```

```javascript
res.status(200).send();
```